A wide handout in Anthropic's `k12-lesson-plan-creation` skill is requested with `"orientation": "landscape"`, which Design pages follow and the Word renderer disregards; leaving it out means portrait. The setting sits beside a page's other fields: `id`, `audience` (teacher or student), `eyebrow`, `title`, the optional `meta` and `theme`, and `sections`, each made of a `heading` and `blocks`. A task's name belongs either in the `heading` or in a block's short lead-in `label`, not in both. Together these fields make up one entry in the `documents[]` array of `lesson.json`.